Rafael works in IT at a furniture retailer, where an older order-management system can send an HTTP request and read back one JSON body, and nothing fancier. He wants it to call a stock-check tool on the team's Model Context Protocol (MCP) server, which streams its replies.

JSON response mode fits this case. It is the choice when a server doesn't need streaming responses, when simpler non-streaming HTTP responses are preferred, or when the server integrates with systems that expect plain JSON. For the StreamableHTTP transport, Rafael sets it in the Python `FastMCP` constructor:

```python
mcp = FastMCP(json_response=True)
```

POST requests then return just the final tool result as plain JSON rather than multiple SSE (server-sent events) messages. The server gives up intermediate progress messages and log statements during execution, which a quick stock check doesn't need.